**I just started a small business and have never touched SEO. I assume OpenSEO for Claude is built for professionals and would be over my head. Is that right?**

Not according to its listing in the Claude marketplace. OpenSEO, a search engine optimization (SEO) plugin for Claude, describes itself as "approachable for entrepreneurs doing SEO for the first time, but powerful to grow with you as you learn." So first-time entrepreneurs are the people the listing names directly, and it claims the plugin stays useful as your skills develop. Its tagline makes the same point: "SEO made simple."